**Q: I deleted the `claude-runner-direct-api` policy, so my Claude Code runners are fully cut off from the Anthropic API now, aren't they?**

Not necessarily. That NetworkPolicy is what gives self-hosted runners on Kubernetes direct access to the Anthropic API alongside the self-hosted Agent Proxy (public beta), and deleting it is only the first step in closing that access. Also remove the `direct-api` label and the `api.anthropic.com` hosts entry from the runner's pod template.

Connections that were already open can stay up after the policy is gone. To cut them, replace the runners that the policy covered. Then run the egress check script, which prints `PASS` on each line when the rule works.